**Some of our organizations still can't use Claude and I honestly don't know what's left to do. Does Claude for Government list the blockers anywhere?**

It does, on the **Readiness** page of the tenant admin portal. That page shows what is blocking the organizations in your tenant from using Claude, and for each item it shows where the item is resolved. You get both the list of obstacles and the place to go for each one, which saves checking the portal's other pages one at a time. The tenant admin portal opens only for tenant administrators, so an organization owner who isn't on that list would need a tenant administrator to check **Readiness**.